After a dynamic workflow run in Claude Managed Agents (beta) produces results that could be better, the first step is reading the workflow that the agent wrote, and changes come only afterward. Since the agent authors each workflow from its instructions, the developer alters how runs behave by altering those instructions, for example by adding a time limit or a rule for failed agents in the domain's own terms. Those instructions live in the agent's `system` prompt.